`user_ids[]`, `limit` and `page` are the three optional query parameters of `GET /v1/organizations/spend_limits/effective` in the Claude Enterprise Admin API (public beta, Enterprise plans with usage credits enabled). `user_ids[]` narrows the list to at most 100 `user_...` IDs and defaults to all members. An entry that isn't a current member is silently omitted from `data`. `limit` sets rows per page from 1 to 1000, with a default of 20. `page` takes the `next_page` cursor from a previous response. The list parameter is repeated once per value:

```
user_ids[]=user_01AbCdEfGh&user_ids[]=user_01JkLmNoPq
```